How do you confirm that what an agent eval depends on is really connected? For something that stores data, put a value in and fetch it again, taking the eval's own path for the read. For a tool, look at the list of tools the Claude agent has and check that the required one is there. Both are examples of the wiring probe that the `/claude-api hillclimb` workflow calls for before any eval score is trusted.